**Blameless review: a ZDR announcement that went out too early**

*Scenario.* A software company serves Claude to business customers, called end customers, through Amazon Bedrock. It opted an AWS account in to the Zero Data Retention for Platforms program, set `bedrock-runtime` to the retention mode `none`, and emailed eligible end customers that zero data retention (ZDR) now applied. A teammate then found three gaps.

*Gap 1: the opt-in was treated as the finish line.* More steps follow it. The company checks its models, sets the retention mode to `none` where that is allowed, and asks its Anthropic account team to confirm that ZDR is on. Eligible traffic moves into the account only after that confirmation, and nobody had requested it.

*Gap 2: `bedrock-mantle` was untouched.* The application also called that endpoint, which has a setting of its own. Changing it takes the request under "Set account-wide data retention in a specific Region" in AWS's data retention guide, sent with the mode `none`.

*Gap 3: two projects on `bedrock-mantle` had their own modes.* A mode set on a project overrides the account's mode, so each such project needs the change too.

*Why the email was wrong.* End customers must not hear that ZDR applies until the account team has confirmed it and their traffic has moved to the ZDR account.

*Actions.* List the endpoints and projects in every region in use, and change modes only in accounts that have ZDR. Leave the mode alone and contact the account team if a checked model's `allowed_modes` lacks `none`, or if the account or project serves Claude Fable, which `none` can block. Ask the account team first if the account or a project is set up for Enterprise Frontier Safeguards.